**`resumption_request_changed`**

`resumption_request_changed` is a 400 `invalid_request_error` code in Resumable Messages, a Claude Platform beta. It means that a field, a beta header, the user profile, or a block differs from what the resumption token allows, or that `max_tokens` is too low. A change in key order can count as a difference. Correct the request and send it with the same token.